**Q: I keep hearing about agents and assumed they were some advanced thing I haven't touched yet. So far I've only given Claude a few tools through the Claude API and let it sort out the task. How far am I from a real agent?**

You've already built one. In an app built with the Claude API, an agent gives Claude a goal and a set of tools, with the expectation that Claude will figure out how to complete the goal through those tools. Supplying tools and letting Claude work out how to finish a task fits that definition. If you had fixed the steps beforehand as a predetermined series of calls to Claude, you would have built a workflow instead.